**Q: Writing a stream fixture for anthropic-sdk-rust. When the server doesn't send a key, I set it to `null` so the shape stays complete, yes?**

No. The anthropic-sdk-rust CLAUDE.md says that in a stream fixture you leave out a key the server omits rather than setting it to `null`. Fixtures in general are built from what the server sends, and the keys and IDs in them are kept obviously fake.

Two nearby rules may affect the same test file. Cases that differ only in input share one parameterized test. A test that changes an environment variable or other process state puts it back.